**Q: User replied "yes" in chat. How does my Claude Code channel report that, and does it approve the tool for the rest of the session?**

It approves only that call. Your channel server sends the notification `notifications/claude/channel/permission` with two fields: `request_id`, echoing the ID Claude Code issued in the permission request, and `behavior`, set to `'allow'` or `'deny'`. Allow lets the tool call proceed, deny rejects it, and neither verdict affects future calls. In TypeScript with `@modelcontextprotocol/sdk`, where `mcp` is your `Server` instance and `request_id` is the ID parsed from the reply:

```ts
await mcp.notification({
  method: 'notifications/claude/channel/permission',
  params: { request_id, behavior: 'allow' },
})
```

Channels are in research preview, and Team and Enterprise organizations must explicitly enable them.